**Q: Experienced IP litigator here. How much of the expert work in a case can the claude-for-legal infringement triage take off my plate?**

Three things stay outside it by its own terms. The infringement-triage skill in Anthropic's ip-legal (IP Counsel) plugin states that it does not substitute for survey evidence, damages experts or claim construction. If a matter needs any of those, running the triage does not replace it.

The skill has Claude list the factors that cut each way across trademark, copyright, patent or trade secret, without reaching a finding. Its memo template may name fact development needed before a decision, such as access logs, prosecution history, market studies or survey evidence, as a recommended next step.